# Code review: a session cleanup script for Claude Platform on AWS

A teammate submitted this shell command to delete a Managed Agents session with the beta Delete Session endpoint on Claude Platform on AWS:

```bash
curl https://api.anthropic.com/v1/sessions/$SESSION_ID \
    -X DELETE \
    -H 'anthropic-version: 2026-10-21' \
    -H 'anthropic-beta: managed-agents-2026-04-01' \
    -H "Authorization: Bearer $ANTHROPIC_API_KEY"
```

**Host.** This is the request form for the Claude API at `api.anthropic.com`. On Claude Platform on AWS the URL is `https://aws-external-anthropic.$AWS_REGION.api.aws/v1/sessions/$SESSION_ID`, with the AWS region inside the hostname.

**Authentication.** Anthropic's AWS example signs the request with SigV4, the AWS request-signing scheme, instead of sending a bearer key. In curl that takes the `--aws-sigv4` option, the access key pair in `--user`, and the session token in `x-amz-security-token`.

**Workspace header.** Delete Session defines three optional headers: `anthropic-version` (string), `anthropic-beta` (array of AnthropicBeta values) and `anthropic-workspace-id` (string). The draft sends two of them, while the AWS example sends all three. Please add the workspace ID.

**What can stay.** The path is correct. `session_id` is the endpoint's only path parameter, a string that names the session to delete, and `$SESSION_ID` fills it.

Suggested revision:

```bash
curl https://aws-external-anthropic.$AWS_REGION.api.aws/v1/sessions/$SESSION_ID \
    -X DELETE \
    -H 'anthropic-version: 2026-10-21' \
    -H 'anthropic-beta: managed-agents-2026-04-01' \
    --aws-sigv4 "aws:amz:$AWS_REGION:aws-external-anthropic" \
    --user "$AWS_ACCESS_KEY_ID:$AWS_SECRET_ACCESS_KEY" \
    -H "x-amz-security-token: $AWS_SESSION_TOKEN" \
    -H "anthropic-workspace-id: $ANTHROPIC_AWS_WORKSPACE_ID"
```

The deletion is permanent, so test the revision on a session nobody needs.